Months ago, a developer at a video game studio created an `ant` CLI profile called `admin` that pointed at the studio's internal gateway. Today she logs in to that profile again to manage members through the Admin API, Anthropic's organization management API, and passes the Anthropic address on the command line. She assumes the profile now uses that address.

An existing `ant` profile keeps the base URL of its first login, so the `--base-url` flag on a later login doesn't replace it. She sets the value explicitly after logging in:

```bash
ant auth login --profile admin --scope "org:admin" --base-url https://api.anthropic.com
ant profile set base_url https://api.anthropic.com --profile admin
```

The second command updates the profile's `base_url` setting to `https://api.anthropic.com`. It belongs in the setup of an admin profile, before she exports the `org:admin` OAuth token for her scripts.